Reviewing a proposed automated check, an internal auditor raises a worry. If the check copies its numbers from the investor statement it is testing, it will always agree with itself. She asks where the figures come from.

The nav-tieout skill, from the statement-auditor plugin in Anthropic's anthropics/financial-services repository, tells Claude to pull each input for the recomputed capital account from the NAV pack, the fund's net asset value package for the period. It names four kinds of input: the LP (limited partner) commitment percentage, the fund-level P&L components, the fee and expense totals, and the waterfall outputs. The reason lies in the roles the skill assigns: the NAV pack is the source of truth, and the generated statement is the thing under test. Claude reaches the pack via the nav MCP data connector and recomputes the account independently.